A demonstrated need in a real workflow, followed by sign-off from the risk owner (the person who owns the data risk), is what usually comes before Claude is allowed to change anything in a connected application. Organizations on Claude Enterprise commonly begin by letting Claude fetch and search through a connector, its link to a system such as a wiki or ticket tracker. The higher level, granted afterward once those two conditions are met, is write access.